**My reimagine run finished but there's no `TRANSFORMATION_NOTES.md`. I think that's normal. Am I right?**

You are. The Code Modernization plugin from Anthropic uses different completion markers for its transform and reimagine stages. For transform, the `modernize-status` command checks each `modernized/$system/<module>/` folder for tests and for `TRANSFORMATION_NOTES.md`, which marks that module's transform as complete. Reimagine puts its output in `modernized/$system-reimagined/`, with per-service acceptance tests, and its completion marker is the `CLAUDE.md` handoff. It does not write `TRANSFORMATION_NOTES.md`, so look for `CLAUDE.md` there instead. In both paths, `$system` stands for the name of the system being modernized.